App Attest replaces both an embedded API key and a developer-run proxy for iOS and macOS apps that use the Claude API. Every installation uses Apple's App Attest service to prove that it is a genuine, unmodified build of the app the developer registered. Anthropic responds by issuing that device a short-lived access token, and the usage is billed to the developer's workspace. Apps adopt it through Claude for Foundation Models, a Swift package in beta that requires the OS 27 betas.